Before trusting advice on whether to quote, a skeptical senior estimator wants to know what goes into it.

Step 2 of the bid/no-bid process in the `customer-inquiry-intake` skill, part of Anthropic's Claude for Manufacturing plugin, scores the recommendation on three inputs:

1. **Capability**, from the plant's capability profile: how far inside or outside the demonstrated envelope the job sits.
2. **The constraint violations** found in step 1, the check against what the plant can build: how many there are, how severe they are, and whether each has a plausible workaround.
3. **Actual cost on comparable prior jobs**, taken from closed work orders in the plant's ERP system (NetSuite or Infor M3).

The inputs are weighted by the estimator's own priorities where those are known. With no cost history, the recommendation scores on capability and dates alone and must say so.